Every single request has to carry `inference_geo: "us"` for inference to stay on US-based infrastructure when a workspace's default cannot be moved off `"global"`. One that omits the parameter may run in any available geography. This is the case on Claude Models on Google Cloud (Anthropic managed), where each workspace permits all inference geos, the Claude Console shows the allowed and default values read-only, and workspace geo (where data rests) is also not configurable. The parameter needs a Claude 4.6 or later model.